**Claude Science: where it lives now**

Claude Science has moved into Claude and is something you turn on there. It used to be a standalone desktop app, and that app has closed. Anyone who worked in the Claude Science desktop app can bring that work over by adding it to Claude at claude.ai/move-claude-science. A migration FAQ is also available for former users of the app. Claude Science needs a paid Claude plan and is in beta.